**Adapting the reinstall commands to an environment with its own names**

Suppose a self-hosted Claude Managed Agents environment on GKE uses the namespace `agents-b`, the Helm release `team-b`, and the values file `team-b-values.yaml`. GKE has dropped the `v1alpha1` Agent Sandbox API, the environment was never switched to `v1beta1`, and its sandbox chart has to be reinstalled. The standard commands use `cma` for both the namespace and the release, so each occurrence needs attention.

From the top directory of the server's release archive, the operator runs:

```bash
kubectl -n agents-b delete sandboxtemplates,sandboxwarmpools --all
kubectl -n agents-b delete secret -l owner=helm,name=team-b
helm install team-b kubernetes/chart --namespace agents-b -f team-b-values.yaml --wait
kubectl -n agents-b rollout restart deployment
```

The release name appears twice: after `helm install`, and in the `name=` label selector. Any `--set` options or additional values files that the environment uses belong on the install line too. Had this environment first been installed from the archive's Kustomize overlay, an operator on Helm 4 would add `--server-side=false`.

In this example the install fails, and the only conflict is on `.spec.replicas`. The operator repeats all four commands with `--force-conflicts` added to `helm install`. Any other failure gets its cause fixed before the repeat. `helm uninstall` isn't used to start clean, because it would delete the sandboxes' network policies.

After the owner references are updated, one cleanup remains. A sandbox deleted before that update leaves its volume behind, so the operator compares two lists:

```bash
kubectl -n agents-b get pvc
kubectl -n agents-b get sandboxes
```

Only a `workspace-<sandbox-name>` volume with no listed sandbox is removed. Its files are permanently lost once it's deleted.